Someone with a folder of interior photos may know what they like without being able to name it, which makes it hard to shop for pieces that match or to explain the goal to a contractor. Image analysis in Claude addresses this: given the saved inspirations, Claude pins down the aesthetic they share. A search across price ranges can follow, separating the purchases to save on from the ones that deserve investment.